Switching off usage credits does not halt a pull request agent that has already been turned on, Anthropic cautioned on November 23, 2026. Usage credits are how these agents are paid for, based on tokens and kept apart from the included usage of a Team or Enterprise plan. The agents in question belong to Claude Ship, Anthropic's beta product for GitHub repositories.